Reducing noise and letting authors track their fixes are the two stated reasons behind how automated reviews are formatted in anthropics/claude-cookbooks. To cut noise, detailed analysis goes into a collapsed block called "Detailed Review", while the summary and actionable feedback are meant to stay visible. For tracking, actionable feedback uses checkboxes:

```markdown
- [ ] General: Description of non-file-specific feedback
```

These rules are among the guidelines of the `review-pr-ci` command.